`"latest"` is the `version` value that makes a Claude Messages API request use the newest version of an Agent Skill, and omitting `version` has the same effect. It suits development, since each iteration is picked up automatically. In production it carries a risk: a version uploaded by anyone in the workspace immediately changes what your agents run. A Python `container` value for development:

```python
container = {
    "skills": [
        {
            "type": "custom",
            "skill_id": "skill_01AbCdEfGhIjKlMnOpQrStUv",
            "version": "latest",
        }
    ]
}
```